After years on the earlier Claude in Slack app, a platform engineering lead named Hana is setting up Claude Tag for her teams. She attached a bundle, which is part of the access Claude works with, and expected it to take effect in the incident channel. Nothing changed there, and mentions of `@Claude` still go unanswered apart from a notice.

Claude Tag bundles apply only where the **New** Claude Tag version answers. A channel where the Legacy version is still in effect gets nothing from a bundle, and Claude doesn't answer mentions in it. Editing the bundle won't help, because the version is the cause. Hana opens the incident channel's page under **Claude's access > Channels** in the Claude Tag admin settings, selects the **Advanced** tab, and sets **Claude Tag version** to **New**.